**Am I right that Lightbringer can critique an invention disclosure from within Claude, beyond checking its format?**

Yes. The Lightbringer plugin for Claude can run Lightbringer's patent-analysis suite on an invention disclosure, the written description of an invention. The suite returns structured feedback in three areas: clarity, problem framing, and completeness. This is listed as its own capability, apart from validating a disclosure against the schema. The analysis suite belongs to Lightbringer, and the plugin lets you run it from a Claude conversation once your Lightbringer organisation is connected. Since the plugin can also update a disclosure, you can read the feedback and revise the draft in the same chat.